At a large telecom, the queue of code changes waiting for review has doubled since developers began using Claude Code. Senior engineers skim everything and fear they are missing what matters. Their manager, Oluwaseun, wonders whether the only choices are hiring more reviewers or dropping human review entirely.

The AI-native SDLC playbook, a Claude Academy course about the software development lifecycle (SDLC), describes a different arrangement. Claude reviews every pull request, and people still review some code by hand. Human review does not disappear; the course explains how Claude's review works and which code people continue to review themselves. That suits Oluwaseun's situation, because the course is written for large enterprises where the review queue cannot be allowed to build and code cannot ship under-reviewed.